**Q: I moved from Client View to Component View in the Zoom web SDK and now I get error 3004. The password field is `passWord` in both, isn't it?**

It isn't; the spelling differs between the two. Error `3004` is WRONG_MEETING_PASSWORD, meaning the meeting password is incorrect. The Zoom plugin for Claude, in Anthropic's knowledge-work-plugins repository, has an error-code reference for the Zoom Meeting SDK for Web that says to verify the parameter for the view you use:

- Client View, which joins with `ZoomMtg.join`, uses `passWord` with a capital W.
- Component View, which joins with `client.join`, uses `password` in lowercase.

After switching to Component View, check that your join options use `password` and that the value is the correct meeting password.